"Out of 50 tasks," reads the caption that a developer at a farming co-op wrote under Claude Opus 5.5's 59.6% research score, in a proposal for a crop-market briefing tool. The caption is wrong.

Anthropic's headline scores on DeepResearch Bench II, a rubric-graded benchmark for research agents, were measured November 3, 2026 and average only the 44 tasks that every setting answered and the judge fully graded. Six were set aside: four biology tasks, one survey of computer security research, and one task where a safety check that Anthropic adds to its own evaluations stopped one Claude Sonnet 5.5 attempt.

The fix is to label 59.6% as a 44-task mean at `medium` effort. Anthropic also reports a 50-task figure that counts refused or stopped attempts as 0, which is 54.6% for Claude Opus 5.5, and the proposal can show both.